Rafael manages a hotel with four ad campaigns. He believes one fills rooms and another does little, but the owner will not let money move on a hunch and wants reasons first.

In the AdWhispr Ads & Marketing Agent plugin, listed in the Claude marketplace, the item for this decision is `budget-reallocation`. Its description reads: "Move ad budget from losers to winners with evidence and explicit approval." It is meant for cases such as a user asking where to shift budget, wanting to scale what works, or wanting to cut what does not. Two conditions in that description matter to Rafael. The move comes with evidence, which gives him something to bring to the owner. It also comes with explicit approval, so the shift from the weak campaign to the strong one is something he signs off on.